A finance director oversees several businesses that each have a Pine Labs merchant account. Her team wants to connect Claude to just one of them, and she asks how the sign-in works and how much Claude would be able to see.

Access to Pine Labs Payments Assistant uses OAuth, an authorisation method in which the user signs in and grants access. The user signs in with Pine Labs credentials, and Claude can only see data for accounts that the user authorises. In her case, the team member signs in with Pine Labs credentials and authorises the one account that is needed. Claude can then answer questions about that account's orders, transactions, settlements and subscriptions, while data from accounts that were not authorised stays out of its view.